**Q: How stubborn should my network handling be in a Python client for Claude Managed Agents async tools? Give up early or keep trying?**

Keep trying, in two separate places. Sending an answer matters because an open tool call waits until it gets one, so Anthropic's example raises the retry count for confirmations and custom tool results:

```python
client.with_options(max_retries=100).beta.sessions.events.send(session.id, events=[reply])
```

Reading has its own loop. When the stream fails or ends before the turn is over, the client pauses one second and reconnects. Only four status codes make it give up:

```python
while True:
    try:
        with client.beta.sessions.events.stream(session.id) as stream:
            ...  # return once the turn is over
    except anthropic.APIError as error:
        if getattr(error, "status_code", None) in (400, 401, 403, 404):
            raise
    time.sleep(1)
```

Any other `anthropic.APIError` leads to another connection attempt.